Priya runs research for a small travel publisher and pays frontier-model rates every time her agent reads another fee page. She wants a cheaper model to do that reading and nothing else.

The Claude Cookbook orchestrator-pattern notebook (July 2, 2026) builds such a search worker with Managed Agents, a beta enabled by `managed-agents-2026-04-01`, using the Python SDK (`anthropic>=2.0.0`). The worker is an ordinary agent with a model, a toolset and a system prompt. Setting `default_config` to `{"enabled": False}` switches off every tool in `agent_toolset_20260401`, and the two `configs` entries switch `web_search` and `web_fetch` back on. The notebook's default worker model is `claude-sonnet-5-5`. The prompt below is shortened.

```python
import anthropic

client = anthropic.Anthropic()
BETAS = ["managed-agents-2026-04-01"]
WORKER_MODEL = "claude-sonnet-5-5"

worker = client.beta.agents.create(
    name="search-worker",
    model=WORKER_MODEL,
    tools=[
        {
            "type": "agent_toolset_20260401",
            "default_config": {"enabled": False},
            "configs": [
                {"name": "web_search", "enabled": True},
                {"name": "web_fetch", "enabled": True},
            ],
        }
    ],
    system=(
        "You are a search worker researching one focused sub-question for "
        "an orchestrator. Use web_search and web_fetch to find the answer. "
        "Always finish by calling send_to_parent with your report."
    ),
    betas=BETAS,
)
```